LGPD and POPIA are the Brazilian and South African entries in the table of privacy regulations to monitor in the compliance-check skill of Anthropic's legal plugin. The skill describes LGPD as similar to the EU's GDPR, requiring appointment of a Data Protection Officer (DPO), and enforced by the National Data Protection Authority (ANPD). For POPIA it names two distinguishing features: oversight by the Information Regulator and required registration of processing. The skill cautions that it is not legal advice and that requirements change frequently.